To get the computer toolset helpers, a TypeScript project needs `@anthropic-ai/sdk` 1.0 or later (`@anthropic-ai/sdk/helpers/beta/toolsets`), and a Python project needs `anthropic` 2.0 or later (`anthropic.tools.computer`). The runtime has to be Node.js 20+ or Python 3.10+, and an Anthropic API key goes in `ANTHROPIC_API_KEY`. Those are the SDK, runtime and key requirements listed for the Computer Toolset Quickstart in anthropics/claude-quickstarts, whose `package.json` and `requirements.txt` pin the SDKs. The TypeScript side installs with:

```bash
cd computer-toolset/typescript
npm install
```